**Q: Can I tell what kind of Slack activity used the tokens, like someone asking Claude versus a routine running?**

Group by `claude_tag_category` in the legacy Claude Enterprise endpoint `GET /v1/organizations/analytics/user_usage_report` (scope `read:analytics`). The field gives the spend category for Claude Tag, which is Claude in Slack:

- `engaged`: a person addressed Claude in a channel or thread
- `proactive`: Claude responded without being addressed
- `scheduled`: a scheduled routine ran
- `monitoring`: Claude watching a channel it was asked to monitor
- `dm`: direct messages with Claude

It is populated only when `claude_tag_category` is in `group_by[]`, and it is null for usage that is not Claude Tag. New categories may be added over time. This per-user report leaves out usage with no user account, such as Claude Tag usage in Slack channels.